**Q: When a new MCP spec version comes out, does each SDK just pick it up whenever its maintainers get around to it?**

For Tier-1 SDKs, the timing is coordinated. The MCP SDK Working Group, which looks after the official Model Context Protocol SDKs, has release coordination in its scope. It aligns the release plans of Tier-1 SDKs with the specification's version dates, so that protocol features land in SDKs on the timelines their tier requires. "Tier" here refers to an SDK's assignment under the SDK Tiering System, which the same group operates.

The group coordinates plans without taking over the releases. Each official SDK's own maintainers still handle that SDK's releases autonomously.